Charges that arrive through AWS Marketplace, permissions governed by IAM, and requests authenticated by SigV4 or an API key can suggest that AWS is also operating the model. One offering pairs those AWS pieces with Claude models on infrastructure that Anthropic manages. It is called Claude Platform on AWS, and the AWS side of it is a commercial integration that covers billing and access.